**Worked example: sizing one opportunity**

Suppose a product manager uses the synthesize-research skill from Anthropic's product-management plugin and needs to size one research finding. The figures below are the skill's own illustrations, not real data.

*Estimate four things.* The skill asks first for addressable users, meaning how many could benefit, estimated from product analytics, survey data or market data. Frequency is classed as daily, weekly, monthly or one-time. Severity is a blocker, significant friction or a minor annoyance. Willingness to pay asks whether addressing the issue would drive upgrades, retention or new customer acquisition.

*Score it.* Impact is calculated with this formula:

```
(Users affected) x (Frequency) x (Severity) = impact score
```

Three more dimensions complete the scoring. Evidence strength reflects confidence in the finding, with multiple sources ranked above a single source and behavioral data above stated preferences. Strategic alignment asks whether the opportunity fits company strategy and product vision. Feasibility covers technical feasibility, resource availability and time to impact.

*Show the math.* The skill's sample wording is: "Based on support ticket volume, approximately 2,000 users per month encounter this issue. Interview data suggests 60% of them consider it a significant blocker."

*State a range.* The write-up says "This affects 1,500-2,500 users monthly" and avoids the false precision of "This affects 2,137 users monthly". It is also transparent about assumptions and confidence levels.

*Rank it.* The opportunity is compared with the others to create a relative ranking, not just an absolute score.

*Make it stand alone.* The skill's output format calls for clear headers and structured formatting, and a reader should be able to understand this finding without reading the rest of the synthesis.